Once a streamed exchange with tools has finished, Go code may need the last message as a whole value. The beta streaming tool runner in the Anthropic Go SDK for the Claude API builds each message itself while the loops over `runner.AllStreaming(ctx)` run. When those loops are complete, the developer retrieves the last one with `runner.LastMessage()`.

```go
runner := client.Beta.Messages.NewToolRunnerStreaming(tools, anthropic.BetaToolRunnerParams{BetaMessageNewParams: params, MaxIterations: 5})
for events, err := range runner.AllStreaming(ctx) {
    if err != nil { log.Fatal(err) }
    for _, err := range events {
        if err != nil { log.Fatal(err) }
    }
}
message := runner.LastMessage()
```